Suppose a team building on the Claude API has chosen its model, fixed its effort setting, and still wants shorter waits. If they turn to the prompt's wording, they need a way to try alternatives and check each against the project's eval. The `/claude-api` skill provides that search as the `hillclimb` subcommand. The team invokes `/claude-api hillclimb` and uses the goal named "Cut latency".